**Q: `default_config` vs `configs` in `agent_toolset_20260401`: what goes in which?**

`default_config` holds the toolset's defaults, and `configs` is a list of settings for individual tools, each identified by `name`. When creating a Claude Managed Agents agent (beta) with Anthropic's `ant` CLI, `default_config: {permission_policy: {type: auto}}` sets the default permission policy, while `configs` switches tools such as `web_fetch` and `web_search` on or off.

An agent with no need for the web gets both set to false:

```sh
ant beta:agents create --name "My Agent" --model '{id: claude-sonnet-5-6}' \
  --tool '{type: agent_toolset_20260401, default_config: {permission_policy: {type: auto}}, configs: [{name: web_fetch, enabled: false}, {name: web_search, enabled: false}]}'
```

For a research agent that does need the web, the two entries become `{name: web_fetch, enabled: true}` and `{name: web_search, enabled: true}`.